Translators at Kenji's agency keep asking for a glossary they can see next to the text while they work in ONLYOFFICE Docs, plus a button to open it. Kenji knows HTML and JavaScript but has never extended the editor itself.

What he needs is a plugin that runs inside the ONLYOFFICE Docs editors, and the `doceditor-plugins` skill gives guidance on those for v10.0.0. The skill ships in the ONLYOFFICE Developer Tools plugin listed in the Claude marketplace. Editor plugins of this kind are HTML/JS add-ons with three parts:

```
config.json
index.html
window.Asc.plugin
```

They add elements such as a toolbar button or a side panel, which are the two things the translators asked for. Kenji avoids confusing this with `apps-plugin-sdk`, a different skill in the same plugin, which concerns ONLYOFFICE Apps plugins made with the Plugins SDK.